When thinking is turned on for Claude Opus 4.6 (`claude-opus-4-6`) or another Claude 4.6 or earlier model, the `thinking` blocks in a Messages API response contain readable text with no further setup. That text is a summary of the thinking, and it appears in each block's `thinking` field. The setting responsible can be written explicitly beside either `type: "enabled"` or `type: "adaptive"` in the request's `thinking` parameter. It is the `display` field, and the value that yields the summary is `"summarized"`.